**Workflow runs and the safe order for archiving or deleting**

A workflow run that is still open, whether running or paused, makes cleanup of a Claude Managed Agents (beta) session unpredictable. An archive or delete call might go through, or it might return a 400 error, and an `idle` status doesn't rule the error out. The dependable order has two parts. First end the runs, either by sending a `user.message` that asks the agent to stop them or by waiting until each one has ended. Then, once the session is `idle`, archive or delete it.